Hours instead of minutes is how long OCR of scanned contracts can take on the small CPU allocations of remote environments like Claude Cowork's cloud sessions or containerized runners. Those environments also erase their filesystems between sessions, which discards the on-disk parsing cache and forces a full re-parse every time. A local machine avoids both problems, since parsing happens once, the cache is keyed by content and each subsequent question begins instantly. For these reasons, the README of Anthropic's Contract Reasoning skill in the Claude for Healthcare plugin advises running it locally.